**Seeing the old value next to the new one in TRES settings**

When a TRES Finance setting is about to change, the user is meant to see a clear comparison of its value before and after. To produce it, Claude is instructed to fetch the existing value of every affected setting ahead of any mutation (a GraphQL write). The requirement comes from the TRES Finance plugin for Claude Code, where the `tres-settings-management` skill lists it as a ground rule named "Read Before Write".